A code review bot adjusts how hard the model works mid-conversation: lightly for style comments, heavily for concurrency bugs. Its maintainers must pick models for two customer installs, one on Claude Platform on AWS and one on Microsoft Foundry.

The bot relies on per-message `effort`, set through a system message's `output_config` under beta `mid-conversation-output-config-2026-07-01`. Both platforms offer the beta, each with a restriction.

On Claude Platform on AWS, the Claude Mythos models do not have it, so that install needs another supported model, such as Claude Opus 5.5.

Foundry covers every model that supports the feature: Claude Fable 5.2, Mythos 5.2, Fable 5.1, Mythos 5.1, Opus 5, Opus 5.6, Sonnet 5.6, Opus 5.5, Sonnet 5.5 and Haiku 5.5 (the last two with thinking on only). However, Opus 5.6 and the Fable and Mythos models have it only on Hosted on Anthropic deployments, so hosting type needs checking.